`stop_reason` tells you how to resume a Claude API turn that ends with an unrun `server_tool_use` block, meaning a call to a tool the API executes itself. A value of `pause_turn` calls for re-sending the assistant content unchanged. A value of `tool_use` calls for sending the response back along with a new user message that holds your client `tool_result` blocks. On both paths the API runs the pending server tool at the start of that next request, so keep the same tools defined. Requests that enable Resumable Messages (beta) continue `pause_turn` with a resumption token.